**AI Catalog lookup in the MCP Inspector's Server Card import**

An AI Catalog is a domain's list of MCP Server Cards, the JSON documents that describe remote MCP servers. The MCP Inspector web client (2.21.0 and later) reads one from **Import from Server Card…** in two cases. A bare domain such as `example.com` is looked up at `https://example.com/.well-known/ai-catalog.json`. A URL that ends in `/.well-known/ai-catalog.json` is read as a catalog as well, which is why a local server's `http://localhost:3000/.well-known/ai-catalog.json` works as input.